Consistent numbers, and a way to see how each one was calculated, are the two benefits that the Motley AI listing attributes to answering from shared definitions. The alternative it contrasts this with is one-off SQL, meaning a database query written for a single question. By the listing's account, Claude avoids that by relying on the governed semantic layer of metric definitions, dimensions and table relationships supplied by the Motley AI plugin in the Claude marketplace.